Priya runs infrastructure for a logistics company whose team manages its Google Cloud resources declaratively. She found a shell script that stands up Claude Gateway on Google Cloud, but she would rather not run a string of one-off commands by hand.

The anthropics/claude-code GitHub repository has what she needs in `examples/gateway/gcp/terraform/`. That directory is the Terraform equivalent of the example's `../setup.sh` script, which runs the deployment walkthrough end to end through `gcloud`. With the Terraform version, end-users provision and manage the gateway on Google Cloud Run using `terraform apply`.

One condition shapes how she treats it. The Claude Gateway on Google Cloud files are provided as a working example rather than a supported production deployment, and they are meant to be adapted to one's own environment. Priya reads the directory as a starting point and adjusts it to fit her company's setup.